**128K output tokens isn't enough for my Claude Opus 4.6 job. Any way to go higher?**

Yes, if you run the job through the Message Batches API. The 128K maximum applies to the synchronous Messages API. In a batch, Claude Opus 4.6 supports up to 300K output tokens when you send this beta header:

```
output-300k-2026-03-24
```

The higher limit is a beta feature, and it needs both the Message Batches API and the header. Several other models support the same header for 300K batch output: Claude Opus 5.5, Claude Opus 5, Claude Sonnet 5.5, Claude Sonnet 5, Claude Haiku 5.5, Claude Opus 4.8, Claude Opus 4.7, and Claude Sonnet 4.6. Check that list before switching models, as Claude Opus 5.6 does not appear on it.